`allowed_inference_geos` is the workspace setting against which Claude Managed Agents validates an overridden inference geo at session create. A session supplies that geo as `inference_geo` inside the `model` override of `agent_with_overrides`, the object that changes an agent for one session, and the value is applied. The `model` object is replaced in full, so an override that leaves `inference_geo` out clears the agent's pin. Such a session follows the workspace's default inference geo.